**Q: What's the most common way people make a Claude app's eval score worse while trying to raise it?**

They see a pattern in a single failure and rewrite the whole prompt around it. To avoid that during hill-climbing (read failures, change the app, rerun the eval), hold each proposed change to three rules:

1. Cite the traces, meaning the run transcripts, that motivate it.
2. Describe the behavior that went wrong instead of pasting the content of the failures into the prompt.
3. Scale the change to how many cases show the behavior, not to one vivid failure.

A pattern that appears in just one case doesn't justify the size of edit that a widespread one does.